**Finding the sensitivity label of an uploaded file**

To learn how a file that a member uploaded is labeled, a Claude Enterprise organization can query the Compliance API. For uploads to either a chat or a project, check the Activity Feed. For a file in a chat, the file metadata and chat messages endpoints are further options. The labels in question are Microsoft Purview sensitivity labels (MIP labels), and their availability in the Compliance API is in beta.